**British dev here. My test asserts `"cancelling"` after I stop a Claude batch, and it fails every time even though the call goes through. Why?**

Spelling. The Claude Message Batches API uses a single l. In the TypeScript SDK, the cancel call returns the batch with `processing_status` set to `"canceling"`:

```typescript
const cancelled = await client.messages.batches.cancel(messageBatch.id);
console.log(`Status: ${cancelled.processing_status}`); // "canceling"
```

In that snippet, `client` is a `new Anthropic()` instance and `messageBatch` came from `client.messages.batches.create()`. The variable name is yours to spell however you like, but the status string isn't. The same applies when you read the batch's results: requests that were canceled show up with `result.result.type` equal to `"canceled"`, again with one l.